# How to Run a Meeting in Component View, Including on Zoom for Government

Component View is the Zoom Meeting SDK for Web's set of embeddable UI components, installed with `npm install @zoom/meetingsdk`. These steps follow the Meeting SDK web reference in the Zoom plugin from Anthropic's knowledge-work-plugins repository.

**1. Create and initialize the client.**

```javascript
import ZoomMtgEmbedded from '@zoom/meetingsdk/embedded';

const client = ZoomMtgEmbedded.createClient();

await client.init({
  zoomAppRoot: document.getElementById('meetingSDKElement'),
  language: 'en-US',
});
```

A government application first obtains its SDK credentials by applying at the ZFG (Zoom for Government) Marketplace at marketplace.zoomgov.com. It can then install a ZFG-specific npm package or configure ZFG endpoints. With the endpoint route, `client.init()` is given `assetPath: 'https://source.zoomgov.com/{VERSION}/lib/av'` and `webEndpoint: 'www.zoomgov.com'`.

**2. Subscribe to events.** Every listener is registered with `client.on()`, which takes the event name and a callback that receives a payload. The `connection-change` event carries the connection state in `payload.state`, `user-added` fires when someone joins, and `user-removed` fires when someone leaves.

```javascript
client.on('connection-change', (payload) => {
  console.log('Connection state:', payload.state);
});

client.on('user-removed', (payload) => {
  console.log('User left:', payload);
});
```

**3. Join the meeting.** The join call is awaited and takes the SDK key, the signature, the meeting number and a user name. The signature is produced by an authentication backend, which the Meeting SDK requires.

```javascript
await client.join({
  sdkKey: SDK_KEY,
  signature: signature,
  meetingNumber: meetingNumber,
  userName: 'User',
});
```

**4. Leave the meeting.** A single call with no arguments, on the same client object, leaves the meeting:

```javascript
client.leaveMeeting();
```